**A token script in an added directory does nothing**

Aisha works in an application repository and pulls in her team's shared tooling folder by starting Claude Code with `--add-dir`. That folder's settings name a script that mints registry tokens, but her plugin downloads go out without a token.

The script is configured as a `headersHelper`, a command whose printed JSON object Claude Code (v2.1.238 or later) sends as HTTP headers. Claude Code ignores a `headersHelper` set in the settings of an `--add-dir` directory. It makes no difference whether the command sits on a marketplace `url` source or on an inline plugin entry, one written directly in the settings file. Only that file's `headers` values are sent.

For a marketplace `url` source, Aisha can declare the command in her user settings or a `--settings` file, where Claude Code runs it without asking.